**Q: One of my peers has negative EBITDA. I figure I still put it in the EV/EBITDA comparison so the table is complete. Does the comps-analysis skill allow that?**

The comps-analysis skill in Anthropic's financial-services repository flags exactly that as a problem. Valuing a negative-EBITDA company on EBITDA multiples is one of its three valuation red flags, and the skill says to use revenue multiples instead. EBITDA is earnings before interest, taxes, depreciation and amortization, and EV is enterprise value. The other two valuation red flags in a comparable company analysis are P/E (price-to-earnings) ratios above 100x without a hypergrowth story, and margins that don't make sense for the industry.